`zoomSdk.config()` is the first call in the immersive-mode quick start of the Zoom plugin (Anthropic's knowledge-work-plugins repository). The code imports `zoomSdk` from `@zoom/appssdk`, passes `version: '0.16'`, and lists the capabilities for the Zoom Apps SDK Layers API: rendering-context control, draw and clear methods, participant access, messaging and events.

```javascript
import zoomSdk from '@zoom/appssdk';

await zoomSdk.config({
  capabilities: [
    'getRunningContext',
    'runRenderingContext', 'closeRenderingContext',
    'drawParticipant', 'clearParticipant',
    'drawImage', 'clearImage',
    'drawWebView', 'clearWebView',
    'getMeetingParticipants', 'onParticipantChange',
    'postMessage', 'onMessage',
    'sendAppInvitationToAllParticipants',
    'onRenderedAppOpened'
  ],
  version: '0.16'
});
```